Logging a single field as the size of a prompt undercounts cached Claude API requests. With a 200k-token cached document and a 50-token question, such a log records 50 where the true input is 200,050 tokens, because `input_tokens` only includes tokens after the last cache breakpoint. Cache reads and cache writes have to be added back in to reach the full figure:

```text
total_input_tokens = cache_read_input_tokens + cache_creation_input_tokens + input_tokens
```